CA replacement is a task that no certificate option for Claude Enterprise MCP tunnels takes off your hands. The CA, or certificate authority, expires, and you replace it in time whether the install uses a setup token, your own CA or your own server certificate. The setup token case deserves attention: the tunnel stack's setup component created that CA and renews the server certificate, yet replacing the CA is still yours to do. Track the expiry dates to know the deadline.